After copying the pieces of a `.claude` directory into a new plugin folder, an author will want to confirm that the Claude Code plugin works before handing it to the team. The way to test it is to launch a session pointed at that folder. Passing the folder's path to the `--plugin-dir` flag does this, as in `claude --plugin-dir ./svg-splitter-review` for a plugin stored in `svg-splitter-review`.